**Q: Someone said the Feature Dev plugin has passed a quarter of a million installs. True?**

Yes, going by its Claude marketplace page. The listing for Feature Dev, at claude.com/marketplace/plugins/feature-dev, showed 256,017 installs, which is a little over a quarter of a million. That number is the count displayed on the listing when it was viewed. Feature Dev is the plugin that offers a structured 7-phase workflow for building features, using three specialized agents named code-explorer, code-architect and code-reviewer for codebase exploration, architecture design and quality review.